Staff join and leave a staffing agency every month, and its IT lead does not want a second list of accounts to maintain just for an AI assistant. Jason Clinton, Anthropic's Deputy CISO, states the matching requirement in "Zero risk isn't the job: a CISO's guide to agentic AI": an agent's identity has to be issued and revoked where the organization already issues and revokes everything else. That place is the IdP, or identity provider, and the existing groups there serve as the unit of policy.

Claude Cowork enforces this with SAML or OIDC for sign-in and SCIM for provisioning accounts. On Enterprise plans, custom roles let admins scope capability by group. If the agency is on an Enterprise plan, its IT lead can give recruiters and finance staff different capabilities through custom roles.